Before routing a workload that contains protected health information (PHI) to a Claude workspace, check whether that workspace uses Anthropic's beta for Zero Data Retention with customer-owned storage. If it does, the PHI can't go there. The service isn't HIPAA-eligible, and an organization's Business Associate Agreement (BAA) doesn't extend to it. The beta in question is Enterprise Frontier Safeguards (EFS).